**Three things a live view can report about the agent**

A live view of a Claude Managed Agents session can show that the agent is busy thinking, what the agent wrote, and that its conversation context was compacted. The written text is taken from `agent.message`. The compaction notice is triggered by `agent.thread_context_compacted`. The busy state can only be an indicator such as a spinner, because the event behind it carries none of the thinking content. That event is `agent.thinking`.